An owner on a Team or Enterprise plan who looks through Organization settings and finds no switch for Claude Cowork's own browser may simply be ahead of a gradual rollout. The switch, labeled Built-in browser, may not show up until the feature reaches the organization. The browser it controls runs in the Claude Desktop app, with support for macOS, Windows, and Linux (beta). While the desktop app is online, people working in Cowork from the web or a mobile device have that browser available as well.